The CLI chatbot project in Claude Academy's course "Building with the Claude API" has the learner build both an MCP client and an MCP server, where MCP is the Model Context Protocol. That arrangement is purely educational: writing both components shows how they communicate and work together. It should not be taken as the usual pattern for production work. In real-world projects, a developer typically implements one of the two, either a client or a server, and not both.